**Safety evaluations and deployment decisions for Claude Opus 5.5**

A spec table answers questions about the 1M token context window or the $4 / MTok input price of Claude Opus 5.5, but questions about safety testing call for a different document. An engineer who wants Anthropic's safety evaluations of Claude Opus 5.5, or the decisions about deploying it, should read the model's system card. It is found on anthropic.com at https://www.anthropic.com/claude-opus-5-5-system-card, and the Claude Platform overview of the model links to it under the label "System card".